The directory `/mnt/memory/<store-name>/` holds an attached memory store inside a Claude Managed Agents session container. A memory store (public beta) is a workspace-scoped collection of small text documents that persists across sessions, and under this path its contents are plain files. The agent can list them with `glob`, search them with `grep`, open them with `read`, change them with `write` or `edit`, and reach them from `bash`. Managed Agents provides no dedicated memory tools. Whether the agent may change the files depends on the `access` value set when the store was attached.